**Q: If one rate is missing, does Claude for Manufacturing just refuse the whole quote? And what happens in the morning report?**

Only the affected line is blocked. A rate can be set through an environment variable or recorded on the plant's rates page. When a rate a line needs is in neither place, the skill blocks that line, names the rate and both ways to set it, says which lines it blocks, and quotes everything the rate does not touch. The morning report has its own case: when downtime cost per hour is not set in either route, the `daily-production-report` skill prices scrap only and states plainly that downtime is unpriced.